Whether a scientist is motivated by discovery, by enabling others, by solving problems or by building things, no answer is wrong. What counts is fit at three points: between the person's values and the project, between the type of project and the framework used to evaluate it, and in communication, which should put the framework first. That principle concludes Phase 7 (Value System Discussion) of Optimization Function Selection, a reference in the scientific-problem-selection skill of Anthropic's bio-research plugin.